An automation engineer at a logistics firm wrote a script that reports who can use each employee-built Plugin in the company's Claude Enterprise organization. He now wants the script to take access away from a teammate who changed departments, and he is hunting for a way to do it through the same API.

The Plugins API does not offer that. Plugin shares are read-only in this API: List Plugin Shares (`GET /v1/organizations/plugins/{plugin_id}/shares`) shows them, while members give and withdraw them in claude.ai. A share is a grant of a member-owned Plugin to the whole organization, an RBAC Group, or one member.

Every share in the list was given by the Plugin's `owner`, so the engineer knows who made the grant. His script can flag the outdated share, and the withdrawal itself happens in claude.ai.